Street names on a courier's parcel labels need only a quick spelling fix, so a Ruby developer wants Claude to skip reasoning altogether and is weighing four models: Claude Opus 5, Claude Opus 5.5, Claude Opus 5.6 and Claude Sonnet 5.6.

In the Anthropic Ruby SDK, the off switch is `thinking: { type: "disabled" }`, and only one of the four accepts it.

- Claude Opus 5 takes it when effort is `high` or lower. Combined with `xhigh` or `max`, it returns a 400.
- Claude Opus 5.5, Claude Opus 5.6 and Claude Sonnet 5.6 return a 400 at every effort, because their thinking is always on.

Effort is the level set through `output_config.effort`. On the three always-on models, the developer omits `thinking` (or sends `{ type: "adaptive" }`) and uses effort to control how deeply the model thinks.